A new hire at a weather-data startup is reading the code behind an agent that reprocesses sensor files on the company's servers. She spots a string with a date in it, `managed-agents-2026-04-01`, and can't tell whether it is a leftover that she can delete.

The string is a beta header. On the Claude API, beta headers give access to experimental features and new model capabilities before they become part of the standard API. This particular value belongs to Claude Managed Agents, which is in beta on the Claude API and Claude Platform on AWS. The startup's agent depends on self-hosted workers, the processes that claim Managed Agents sessions and run their tool calls on the startup's own machines, and these require that header. She should leave the value exactly as written, because it is how the code opts in to the beta feature.